**Q: My C# loop over beta files checks `HasMore` and passes `LastID` as `AfterID` to get the next batch. What replaced that?**

Version 12.44.0 (2026-08-27) of the Anthropic C# SDK changed how `client.Beta.Files.List()` pages. It began returning a `FileListPage` over a `FileListPageResponse` that carries `Data` and `NextPage`, and `FileListParams` began paginating with `Page` / `Ids`. The earlier shape was `Data`, `HasMore`, `FirstID` and `LastID`, with `BeforeID` / `AfterID` as parameters, so a manual loop needs to move to the new properties.

`Paginate()` was unchanged, so calls to it stay as they are. Check your beta Skills listing code too: `SkillListPageResponse` and `VersionListPageResponse` dropped `HasMore` in the same release.